Getting an option to take effect on Claude Code's built-in security plugin for organizations depends on spelling its `pluginConfigs` key correctly. Two ids exist. The earlier one, `sec-default@builtin`, is accepted by the CLI for a restriction supplied through a host's `--managed-settings`. The plugin itself, `sec-default`, reads its options under one spelling alone, the current id that the CLI builds it in under: `cc-plugin-sec-default@builtin`.